**`tools.mcp_toolset.default_config`**

`tools.mcp_toolset.default_config` belongs to the `anthropic_beta_agent` data source of the Anthropic Terraform provider (public beta), which retrieves a Claude Managed Agents agent. The provider describes it as the "Resolved default configuration for all tools from an MCP server." It contains two read-only attributes:

```
tools.mcp_toolset.default_config
  enabled            (Boolean)
  permission_policy  (Attributes)
```

`enabled` is a true-or-false value, while `permission_policy` is a nested object that gives the permission policy for tool execution.